**Q: Coming from webhook-style integrations: to run Claude Managed Agents custom tools on my own machine, I assume I need an inbound route plus some way to verify callers?**

Neither is needed. Your orchestrator, the process that executes the tools, acts as a client and not as a server. It already holds the session's SSE stream open using your Anthropic API key, and `agent.custom_tool_use` events arrive over that stream. After running an allowed call, it returns `user.custom_tool_result` through `events.send()` under the same key.

Your side starts both the stream and the send, so the pattern exposes no public endpoint and nothing unauthenticated is listening for tool calls.